**Q: The advisor tool in Claude Code is deprecated, but I still rely on it. Can I keep it after it gets turned off?**

Yes, through the environment variable `CLAUDE_CODE_ENABLE_DEPRECATED_ADVISOR`. Giving it the value `1` lets you continue using the deprecated advisor tool after it turns off, on Claude Code v2.1.353 or later. Location matters: Claude Code honors the variable in your shell, user settings, or managed settings, and ignores it in project and local settings. To set it in your user settings, add it under the `env` key of `~/.claude/settings.json`:

```json
{
  "env": {
    "CLAUDE_CODE_ENABLE_DEPRECATED_ADVISOR": "1"
  }
}
```